**Interview question with a model answer: is disabling thinking the same as lowering effort?**

*Question.* A candidate is shown a Claude Messages API request to Claude Haiku 5.5 that sets `thinking={"type": "disabled"}`, and is asked whether this simply amounts to very low effort.

*A strong answer.* The two controls are separate. Thinking is reasoning that Claude does apart from its answer. On Claude Haiku 5.5 (`claude-haiku-5-5`), which accepts `"disabled"` at `high` effort or lower, that value removes thinking from the whole turn. Claude Haiku 5.5 starts on its answer or first tool call at once, no reasoning blocks appear, and the response holds only text and tool calls. Effort does not go away in this mode. It continues to apply to that text and those tool calls, so the effort level still has to be chosen.

Lowering effort while leaving thinking available has a different result. Responses get faster or cheaper, and Claude retains the ability to think through the rare request that is hard. Disabling thinking gives that ability up: short, routine tasks take less time and fewer tokens, while tasks with several steps lose quality. Because many models do not permit turning thinking off, reduced effort is the better thing to try first.

*Follow-up.* What if the product only needs users not to see thinking text? Neither control is the right tool for that. Setting `display` to `"omitted"` in the thinking configuration hides the text, with thinking left on.